Classic projects, the classic version of projects in Claude Cowork, aren't available in Claude Code. These are the Cowork workspaces that group related tasks with their own files, context, instructions, and memory. A separate, new version of projects exists in beta, and that version works in Claude Code where it's turned on.